Memory-related Claude API requests (memory stores, memories and memory versions) have two 403 messages when sent from a `limited` cloud sandbox in Claude Managed Agents (beta):

- Starting with `This credential's organization is not allowed from this sandbox or network.`: the request failed because another organization owns the key.
- Starting with `Requests sent from a sandbox with restricted network access are not allowed to create, change or delete memory stores or memories.`: any other such request that makes a change.

For either message, move the call out of the sandbox.